`anthropic-version` is a request header accepted by the Claude API's Create RBAC Group endpoint, `POST /v1/organizations/rbac_groups`. It holds a string and is optional for this call, which is a beta endpoint for Claude Enterprise organizations only. The example request in the Claude API reference includes it with the value `2026-10-21`, written in curl as follows:

```bash
-H 'anthropic-version: 2026-10-21'
```